`webhook_endpoint_id` is the only path parameter of the Claude API's Get Organization Webhook Endpoint operation, `GET /v1/organizations/webhooks/{webhook_endpoint_id}`. It is a string that holds the ID of the webhook endpoint to retrieve, and its maximum length is 2048. The operation is in beta, so the request also needs the header `anthropic-beta: webhooks-2026-10-07`.